Feature films need longer synopses than shorts in a film festival's program generator. The Java developer has a finished request to Claude and looks for a way to raise its token limit in place, but request and response objects in the Anthropic Java SDK have no setters. A change is made by copying: `toBuilder()` turns the built object back into a builder, and `build()` produces the modified copy.

```java
MessageCreateParams params = MessageCreateParams.builder()
    .maxTokens(1024L)
    .addUserMessage("Write a synopsis for the program")
    .model(Model.CLAUDE_OPUS_5_6)
    .build();

MessageCreateParams feature = params.toBuilder()
    .maxTokens(2048L)
    .build();
```

The new limit lives only in `feature`, so that is the object to send for a long synopsis. Changes to a builder never reach an object that was built earlier, which leaves `params` at 1024 tokens for the short films. Most request and response classes have `toBuilder()`, while unions and enum-like classes do not.